**Q: What is Ubersuggest in the Claude marketplace?**

Ubersuggest is a plugin for search engine optimization (SEO) research, listed in the Claude marketplace at claude.com/marketplace/plugins/ubersuggest-by-neil-patel. Its listing sums it up in one line: "Keyword research, competitor analysis, backlinks, site audits and AI search visibility — powered by Ubersuggest." Those five areas cover finding search terms, studying rival websites, examining the links that point to a site, checking a site for technical issues, and seeing how a brand appears in the answers of AI assistants. The listing page has an "Add to Claude" button, and you connect an Ubersuggest account to get started.